The single most effective security action open to someone without a security team takes no ongoing effort, according to Anthropic. That action is enabling automatic updates wherever they are offered, which covers the operating system, the browser and applications. Anthropic makes the claim in "Preparing your security program for AI-accelerated offense," in the part addressed to small organizations, solo developers and open-source maintainers.